**Q: A colleague told me Microsoft Foundry is stuck on the oldest version of Claude's web fetch tool. Is that true for all of Foundry?**

Only for part of it. The answer depends on who hosts the deployment. Foundry deployments hosted on Anthropic support all web fetch versions through the Messages API:

- `web_fetch_20250910`: basic fetch
- `web_fetch_20260209`: dynamic filtering only
- `web_fetch_20260309`: dynamic filtering and cache bypass
- `web_fetch_20260318`: the latest, which supports dynamic filtering and adds response inclusion control

Your colleague's description fits deployments hosted on Azure, which are limited to `web_fetch_20250910`. Dynamic filtering lets Claude run code to trim fetched content before it enters the context window, and it is available with Claude 4.6 and later models and Claude Mythos Preview.